Six phrases serve as the triggers for one skill in the partner-built Zoom plugin for Claude: "meeting sdk android", "zoom android sdk", "android default ui", "android custom ui", "join meeting android" and "start meeting android". Every one of them contains the word "android". They appear under the `triggers` key, directly after this setting:

```yaml
user-invocable: false
```

The skill that carries this setting and these phrases is `zoom-meeting-sdk-android`, kept in Anthropic's `anthropics/knowledge-work-plugins` repository for apps built on the Zoom Meeting SDK for Android.